An operator sees a Claude Managed Agents session stopped at its budget cap with several dynamic workflow runs open, and tries to close them with a stop command before adding more budget. The runs do not end. The budget paused them before the command arrived, and at the cap a `user.interrupt` terminates none of them. The operator should expect those same runs to still be open when the budget is later raised or removed.